On the roadmap for a flashcard study app sits a login button that lets students use their Claude identity. The company's only Anthropic organization is the one that it reaches through AWS, and the developer goes looking for a place to register the app there.

The feature is signing in with Claude, which is in beta and is not currently available on Claude Platform on AWS. To support it, the developer creates the app in an organization on the first-party Claude API instead.

Claude Platform on AWS generally passes beta features through with the standard `anthropic-beta` header, so the exceptions are easy to miss. Besides signing in with Claude, two other betas are not available on the platform: linked billing and workload authorization grants. A roadmap item that relies on any of these three can't currently be built on Claude Platform on AWS.